**The conversation mentions a file that no longer exists**

Six weeks into a project, a Claude Managed Agents (beta) session still holds every earlier turn, including the one where the agent saved a data file, yet the file is gone. Frequent use of the session in the meantime wouldn't have changed that. The two things expire independently: the contents of the sandbox last 30 days from its creation, whereas only deleting the session removes the turns. Those turns are the conversation history, and the file was part of the sandbox state.